**Healthcare applications limitation of Claude vision**

The healthcare applications limitation draws a line between two kinds of medical imagery. Claude models, including Claude Opus 5.6, can analyze general medical images. They are not designed to interpret complex diagnostic scans, with CTs and MRIs as the named examples. Whichever kind of image is sent through the Claude API, Claude's output should not be considered a substitute for professional medical advice or diagnosis.